# Enforcing and auditing agents: two questions compared

Security and IT teams face a pair of questions about autonomous agents, according to the description of the Anthropic and Google Cloud webinar "Claude on Google Cloud: Monitoring and Securing Agents at Scale". One asks how to enforce what an agent is allowed to do. The other asks how to trace and audit what it actually did. The description traces both to the same change: agents can now act across systems, decide without a person manually reviewing the decision, and run at scale.

The tools that the webinar names line up against the two questions as follows.

| | Enforcement | Tracing and auditing |
|---|---|---|
| Question | What is the agent allowed to do? | What did the agent actually do? |
| Role of the Claude Agent SDK | Its hooks and permission layers let developers enforce policy on every tool call | It emits OpenTelemetry traces and audit events |
| Other tools named | Agent Identity, Cloud IAM and Agent Gateway | Google Cloud Observability, which receives the traces and audit events |

On the enforcement side, the webinar teaches how to give each agent a scoped identity. It also teaches how to enforce policies at two levels, per agent and per user, using Agent Identity, Cloud IAM and Agent Gateway.

Anthropic's Claude Agent SDK, which the session uses to build Claude agents, appears in both columns. The description credits it with hooks and permission layers for enforcing policy at each tool call, and with emitting the OpenTelemetry traces and audit events that go into Google Cloud Observability.